**`/stop` in Claude Code**

`/stop` stops a Claude Code background session, meaning a session detached to keep running as a background agent. It acts on the background session you are attached to, or on the one you send it to as a peek reply. Stopping keeps the transcript and any worktree. `/stop` is not the way to merely step away: to detach and leave the session running, use `/exit` or press `←`.